The `<use_interesting_themes>` block in `FRONTEND_AESTHETICS_GUIDE.md`, a Claude prompt guide in Anthropic's archived `riv2025-long-horizon-coding-agent-demo` repository, lists three groups of reference themes. One group is IDE/terminal themes. The second, cultural aesthetics, covers Cyberpunk, Solarpunk, Vaporwave and Dark Academia. The third, design movements, covers Y2K, Brutalism, Memphis and Swiss International. All are given as inspiration for building distinctive interfaces.